**Q: Median latency looks great, yet the service calling our Claude API endpoint keeps missing its cutoff. What should we be measuring?**

The median is the wrong lens here, because half of all requests are slower than it. When the caller is a machine with a deadline, the wait that usually matters is the whole call at a high percentile, compared against that deadline. Time the complete call rather than the first output, look at the slow end (p90 is the slowest 1 in 10, p99 the slowest 1 in 100), and check it against the cutoff. Note that p99 needs many tasks to be reliable; from a few dozen it is only a hint.